**Cached prefix plus Batch API: do I lose the discount on those tokens?**

*A coworker says the Claude Platform's batch discount only covers fresh input and output, so jobs that lean on prompt caching barely benefit. True?*

Your coworker has it wrong. The Batch API halves the price of every token in a request, and tokens handled by prompt caching (the feature that reuses repeated context) are included in that 50% cut. What you give up is control over timing: results can come back at any point inside a 24-hour window, so don't plan on a particular hour. If your job can tolerate that wait, a cache-heavy workload gets the same 50% reduction as an uncached one.